**Q: Which background model calls does Claude for M365 make that are specific to Word, PowerPoint, or Outlook?**

These calls are helper requests, sent to the same model endpoint as chat messages. In Word and PowerPoint, they check how the document or a slide looks once Claude has edited it. Word has one more: a check of Claude's reasoning before it edits legal language.

Outlook has three. One rewrites a passage the user selects in a draft. Another learns the user's writing style from recent sent mail, each time the user agrees to it. The third learns draft preferences from the user's edits to drafts, but only while learning draft preferences is on, and that feature is off unless Anthropic turns it on.